**Requests failing behind a proxy on Bedrock, Vertex AI or the Claude apps gateway**

Effort became enabled by default for Claude Code on the Claude apps gateway, Vertex AI and Bedrock in release 2.1.359, dated January 5, 2027. Unrecognized model names were included too, with inference profile ARNs and newer models given as examples. One possible consequence is that requests sent through a proxy begin to fail. In that situation, set the variable `CLAUDE_CODE_MODEL_CAPABILITIES` to the value `-effort`.